**`structured_output` and `--json-schema`**

`structured_output` is an output of the Claude Code Base Action (`anthropics/claude-code-base-action@beta`). It is a JSON string containing the structured output fields when `--json-schema` is provided in the `claude_args` input. A later workflow step reads it as `steps.<id>.outputs.structured_output`, where `<id>` is the id of the step that ran the action. The action's README recommends this pairing for typed automation output, in preference to parsing the full execution log found at `execution_file`.